Away from her desk, Fatima sends a message through Slack to a Claude Code session that has no interactive terminal, asking it to pick up a plugin she just updated. The plugin stays on the old version, and she gets this reply:

```text
/reload-plugins isn't available over a remote connection in this session.
```

In sessions without an interactive terminal, such as the desktop app, the Agent SDK, or non-interactive mode with `-p`, `/reload-plugins` requires Claude Code v2.1.260 or later and runs only when you type it into the session yourself. The `-p` prompt and the desktop app's prompt box are examples of direct entry. When the command arrives by another route, such as Remote Control or a message relayed from Slack, Claude Code gives the reply above and reloads nothing. Fatima needs to enter the command directly in the session.